**Texting Claude Code from a Mac without creating a bot**

Someone on macOS who wants to message a running Claude Code session, but doesn't want to create a bot or connect an outside service, has an option that works from local data. Incoming messages are read straight from the Messages database, and outgoing answers are sent with AppleScript. No bot token is involved, though a Mac is required. The plugin that works this way is the iMessage channel, one of the Claude Code channels (MCP servers that push events into an open session) included in the research preview.